A short-lived Zoom SDK signature token can conflict with a rule that Zoom may enforce, `exp - iat >= 2 hours`. Backdating the issue time `iat` by 7200 seconds and placing the expiry `exp` 10 seconds ahead meets the rule while keeping the token brief:

```javascript
const iat = Math.floor(Date.now() / 1000) - 7200; // 2 hours ago
const exp = Math.floor(Date.now() / 1000) + 10;   // 10 seconds from now
```

This workaround is given in "Known Limitations & Quirks", a reference in the partner-built Zoom plugin for Claude in Anthropic's knowledge-work-plugins GitHub repository.